A listing of files from the Claude Files API can span more than one page, and a Ruby program that wants every entry has to move through all of them. The Anthropic Ruby SDK, from version 1.64.0 and without a beta header, offers an iterator that carries on from page to page. It is named `auto_paging_each`, and it is supported by `client.files.list`.